When a user mentions a QBR (short for Quarterly Business Review), a quarterly review or a partner business review, the EULER for Partner Managers plugin for Claude has a skill meant for that request. The result is a review document about one specific partner, built with EULER MCP tools. That skill is named `generate-qbr`.